**Am I right that the Alteryx plugin for Claude is cloud-only, with nothing running on my own machine?**

No, it has a local piece as well. The Alteryx plugin in the Claude plugin marketplace on claude.com includes two connections, and only one of them points to a cloud address. The connection named "Alteryx" connects to us1.alteryxcloud.com. The second, named "Alteryx Local", runs on your computer.

The names are easy to confuse because the cloud connection has the same name as the plugin itself. In the plugin's list of what's included, plain "Alteryx" is the entry that reaches us1.alteryxcloud.com, and the word "Local" marks the entry that runs on the user's own computer.